A developer building a slide-deck generator for consulting firms sketches an automation: whenever a firm's name vanishes from Anthropic's file of qualifying companies, move its traffic off zero data retention (ZDR). That rule isn't needed.

On Claude Platform, an end customer who was eligible when the platform first served them with ZDR remains eligible after coming off the eligibility list. The exception is when Anthropic tells the platform otherwise. The firm's mark on its user profile is also untouched by a new or retired list version and doesn't have to be sent again.

One model has its own reference date. For Claude Opus 5.6, a firm must be eligible when it is first served with ZDR on or after February 1, 2027. New versions of the list are for firms that the slide-deck company hasn't marked yet.